**Dead code and extension points in the run1-toml port**

Anthropic's code-migration-kit-with-claude-code preserves a difference report from run1-toml, the kit's first dogfood run, which ported `encoder.py` from the Python library toml 0.10.2 to TypeScript. The report compares Translation A, written to the kit's rulebook, with Translation B, a scratch baseline. Several of its rulings concern code that appears removable.

On unreachable code the ruling was split. The strip of a `u` prefix (py:90-91) was genuinely dead, and B's removal of it was harmless. The report called that difference "both defensible" and described rulebook section S0, which forbids deletion, as too blunt there.

The flatten loop in `TomlArraySeparatorEncoder.dump_list` (py:257-265) only looked dead. Python allows a subclass to override `dump_value` so that it returns an array, and the loop consumes that array. B replaced the loop with a plain single-pass one and so foreclosed the behavior, while A ported it 1:1. Row 10 was ruled "rulebook right". The migration inventory's row for encoder.py:260 had explicitly forbidden deleting the branch, and the report noted that this row anticipated exactly the subclass case. Following that row, A typed the variable so that the branch survived strict tsc:

```ts
t: Array<string|number|(string|number)[]>
```

The `dump_funcs` dispatch table raised a similar question at a larger scale. B restructured it into a `switch`, which forced it to delete `TomlNumpyEncoder` and to weaken `TomlPreserveCommentEncoder` to duck typing. The report again ruled "rulebook right" and took those losses as a demonstration that the table is structural, not stylistic.